**What the knowledge-work-plugins README claims about shared plugins**

Anthropic's README for the knowledge-work-plugins repository says that as a team builds and shares plugins, "Claude becomes a cross-functional expert." A plugin here is a bundle of skills, connectors, slash commands and sub-agents for a job function. The README explains that the context a team defines "gets baked into every relevant interaction." The consequence it draws is that leaders and admins can spend less time enforcing processes and more time improving them.